When text collides or gets truncated on a slide, a 1-2pt smaller font is the first remedy to try. Shorter wording comes next, and moving elements or resizing containers comes last. After a fix, the slide is rendered and inspected once more, and work continues only when everything fits cleanly. That order of repairs is prescribed by fsi-strip-profile, the skill for investment banking company profiles in Anthropic's GitHub repository anthropics/financial-services.